The `actor` object in a List Effective Spend Limits row (Claude API, `GET /v1/organizations/spend_limits/effective`, for Claude Enterprise and not Claude Console organizations) describes a member when its `type` is `user_actor`. It then holds `user_id`, `name`, `email_address` and `deleted`. The example response shows placeholder values:

```json
"actor": {
  "deleted": true,
  "email_address": "email_address",
  "name": "name",
  "type": "user_actor",
  "user_id": "user_01WxYzAbCdEfGhJkMnPqRsTu"
}
```